Two separate questions about Claude Sonnet 5 lead to two separate documents. If the question concerns safety evaluations or deployment decisions for the model, the answer is in the Claude Sonnet 5 system card on anthropic.com. If the question is which prompt Claude Sonnet 5 uses on claude.ai and the Claude apps, the answer is on the Claude Sonnet 5 system prompt page, part of the Claude Platform release notes on platform.claude.com.